**Questions and answers: "I built an entire music tech company with Claude"**

**What does this title refer to?**
It is the title found in the page address of a Code with Claude session on claude.com. The session concerns a company that makes music technology.

**Where is the company run from, and how many employees does it have?**
Estonia is its base, and it has no employees. The session description opens with the words "Zero employees from Estonia."

**What is the company shipping?**
The description names four products: a macOS gesture-to-MIDI app, Eurorack modules, a remote synthesiser platform and a collaborative music machine.

**What do "gesture-to-MIDI" and "Eurorack" mean?**
MIDI is a protocol that electronic instruments and computers use to exchange musical messages such as notes. A gesture-to-MIDI app converts gestures into MIDI messages. Eurorack is a format for modular synthesisers, which are instruments assembled from separate units called modules.

**Which product is tied to a named operating system?**
The gesture-to-MIDI app is, since the description identifies it as a macOS app.

**Is any award mentioned?**
Yes. After listing the products and the work done with Claude, the description cites a Creative Exploration prize from a hackathon, which is a time-limited event for building projects.

**Whose account is this?**
The four products, the prize, the location and the headcount all come from the description published for the Code with Claude session.